Marcus owns the Claude Team plan organization for a twelve-person architecture studio. He notices staff downloading spreadsheets that Claude made, although he never turned anything on, and he wants to know what the code behind those files can reach online.

What he is seeing is code execution and file creation, which lets Claude run code to build files. On the Team plan it is enabled by default at the organization level. Its network setting, **Allow network egress**, is also toggled on by default, but with access to package managers only, meaning the services from which Claude installs software packages.

As an organization owner, Marcus can go to **Organization settings > Capabilities** to disable the feature for the whole organization, or leave it on and change or disable its network access.